**Q: My understanding is that one agent with skills often beat multi-agent setups in Anthropic's enterprise comparisons. Right?**

Correct, with the qualifiers intact. In the October 22, 2026 article "Building agents: When to fold subagents into your main agent loop," Anthropic reports that its Applied AI team found a pattern of enterprise agent deployments that benefited from folding routers, planners, and domain subagents into the main agent loop. Across several enterprise deployments, Anthropic compared three designs: a single agent with skills, one prompt for everything, and a subagent design. The single agent with skills frequently outperformed both alternatives on quality, and often did so at a lower cost and latency per task. Anthropic's words are "frequently" and "often," so it does not claim the single agent won every comparison.